**Finding which user profiles have an open enforcement action**

To learn whether Anthropic currently restricts or bans any of your Claude API organization's user profiles, list the profiles by enforcement status rather than depending on an event. Absence is informative: when a profile shows up in none of the lists, no action is open against it. This listing is how you catch up on user profile events in organization webhooks, a beta feature. You can register those event types on an endpoint, although Anthropic does not deliver them.